Internally, a landscaping-proposal product is still called "project-fern," and its icon is a gray placeholder square. The designer asks whether that matters for the screen where a landscaping company agrees to pay for its own Claude usage, since that screen isn't part of their site.

It matters, because the customer reads those details while deciding. In Linked billing, a feature of the beta Claude Platform OAuth service, the customer lands on Claude's approval page at `auth.claude.com`. That page shows three things about the OAuth app, which is the product's registration with Anthropic: its name, its logo, and what it asks for.

The team gives the app the product name and logo that landscapers already recognize, so the Admin or Billing role holder who approves can match the page to the product.